**My usual recipe for JSON is to prefill the reply with a brace, tune sampling and force a tool. Does that carry over to Claude Fable 5.1 or 5.2?**

None of the three does. Claude Fable 5.1 and Claude Fable 5.2 support neither prefill (writing the start of the assistant's reply yourself) nor sampling parameters, and `tool_choice` set to `any` or `tool` returns a 400. Thinking is always on, with default effort `high`.

Both models have a 512-token cache minimum, Claude Fable 5's tokenizer, 1M context and 128K max output. The Python SDK's Models API confirms the limits live:

```python
m = client.models.retrieve("claude-fable-5-2")
m.max_input_tokens   # context window
m.max_tokens         # max output tokens
```